**Worked Example: Matching a Data Team's Tasks to Snowflake CoCo and Cortex Agents**

Consider a hypothetical data team with two tasks. It needs to fix and ship a data pipeline, and it wants to automate a workflow that prepares data and then analyzes it. Its organization already has a commitment with Anthropic. Snowflake's listing on the Claude Marketplace points to an answer for each task and for the purchase.

**Task 1: the pipeline.** This is development work, which falls to Snowflake CoCo. CoCo is a coding assistant powered by Claude, and the listing describes it as schema-aware and built for the customer's Snowflake environment. The team's developers would use it to write the pipeline code, debug it and deploy it. CoCo covers the same three activities for applications.

**Task 2: the workflow.** Because this job has several steps, it suits Cortex Agents. These are Claude-powered agents that Snowflake customers build and deploy to automate multi-step data workflows, from preparation through analysis. The team would build an agent for its workflow and deploy it. According to the listing, such agents operate on governed data and come with observability and spend controls.

**The purchase.** Snowflake can be bought through the Claude Marketplace. Since the organization in this example has an existing Anthropic commitment, it can apply that commitment to the purchase.